**Q: I think the Shopify plugin for Claude handles collections as well as individual products. Is that correct, and what are those tools called?**

That's correct. The Shopify plugin in the Claude marketplace has five collection tools: `search_collections`, `get-collection`, `create-collection`, `update-collection` and `add-to-collection`. The first four follow the same naming pattern as the plugin's product tools `search_products`, `get-product`, `create-product` and `update-product`. The fifth, `add-to-collection`, is named for adding to a collection. When you write these names out, keep in mind that `search_collections` is plural and uses an underscore, whereas the other four are singular and use hyphens.